Sleeping exactly one second and trying again looked correct to the developer of a staffing agency's maintenance bot. The 429 response said `retry-after: 1`, after all. Yet the bot loops, collecting one refusal per second.

Two budgets in Anthropic's Compliance API answer a 429 with a `retry-after` of `1`. One is the second request budget on the remote session endpoints, which serve sessions run in the cloud. The other is the delete budget for project and file deletes in the new projects experience. In both, `1` is a minimum wait and nothing more. The bot should wait that second once, then back off exponentially if the 429 repeats.

```python
def delay(retry_after, repeats):
    # repeats: consecutive 429s seen before this one
    return max(retry_after, 2 ** repeats)
```